**Q: Prerequisites for the claude-quickstarts OpenShell demo?**

The demo, which runs Claude Managed Agents sessions in NVIDIA OpenShell sandboxes on your own hardware, needs five things. You need Docker 28 or later, `jq` 1.6 or later, and the `ant` CLI at version 2.0 or later. You also need to be authenticated, and you need OpenShell itself. These commands install the CLI and log in:

```sh
brew install anthropics/tap/ant
ant auth login
```

The login is done once. As an alternative to `ant auth login`, you can export `ANTHROPIC_API_KEY` in your shell.